**Writing a thin HTTP wrapper, no SDK. What routes and verbs exist for a single WIF rule?**

These Claude Admin API routes cover one Workload Identity Federation (WIF) rule, on the host `https://api.anthropic.com`:

| Route | Verbs | Purpose |
| --- | --- | --- |
| `/v1/organizations/federation_rules/{rule_id}` | `GET`, `POST` | Read or update the rule |
| `/v1/organizations/federation_rules/{rule_id}/workspaces` | `GET`, `POST` | Manage workspaces where it mints tokens |
| `/v1/organizations/federation_rules/{rule_id}/workspaces/{workspace_id}` | `DELETE` | Remove one workspace |

Updates go through `POST`. Each request needs the API version header and an `org:admin` OAuth bearer token. As an OAuth caller you can modify only rules whose `oauth_scope` is `workspace:developer` or `workspace:inference`; any other scope has to be changed in the Claude Console.